A fitness coach who posts short workout clips to social apps notices an option for 60 frames per second while pricing a resolution boost, and she asks herself whether smoother motion is worth paying for.

In QuickDesign, the `--fps60` flag on the Topaz upscaling model `topaz-video-upscale` multiplies the cost by two. The QuickDesign skill says to use it only when downstream playback is genuinely 60fps. Its reasoning is that most social platforms run at 30fps, so the extra frames are wasted there, and it calls the bump rarely worth double the price for short-form social video. Unless her platform requires otherwise, the skill's advice for the coach is to stay at the native 24 or 30fps. The doubled price can be seen with:

```bash
quickdesign cost topaz-video-upscale -d 24 -r 4k --fps60
```